**Is the idle timeout on Claude Code's streaming hardcoded? I'd like to change how long it tolerates a quiet stream.**

It became configurable in Claude Code 2.1.84, released March 26, 2026. That release added the `CLAUDE_STREAM_IDLE_TIMEOUT_MS` environment variable, which configures the threshold of the streaming idle watchdog, the check that watches for a stream going idle. The default given in that release was 90 seconds.

Set the variable in the environment where Claude Code runs to use a different threshold, or leave it unset to keep the default. Note the exact prefix: the name starts with `CLAUDE_STREAM`, with no `CODE` in it. Run `claude --version` to confirm that you have 2.1.84 or later.